**Can baseline scores play any part in choosing which cases go to train and which to test? This is for iterative tuning of a Claude agent's instructions.**

They can't. When an eval will be hillclimbed (improved round by round against its score) with a split, train and test must be the same population. Draw the split at random and never by baseline score.

Stratify the draw by `tags[0]`, the first tag on each case, so that each category appears on both sides in similar proportion. If your cases carry first tags such as "billing", "shipping" and "returns", randomly divide the cases within each tag between train and test. How a case scored at baseline has no say in where it lands.